Two services at a travel company, a booking bot and an itinerary planner, have different API keys for the same workspace. While testing the planner, a developer lists stored files and sees ticket PDFs that the booking bot uploaded during unrelated chats. She had expected each upload to stay tied to its own conversation.

This is how the Claude Files API scopes access. An uploaded file belongs to the workspace, and it is not scoped to an end user, a conversation, or a session. Any API key with access to a workspace can access any file uploaded to that workspace, so the planner's key reaches the bot's tickets.

The workspace is the isolation boundary for files. If the company wants the two sets apart, it puts them in separate workspaces and uses keys scoped to each. The record of which traveler owns which file lives in the application.